**Q: Got a 403 from Claude Tag saying "repository_dispatch is not permitted for this session type." I've re-granted the repo twice. What am I missing in the repo permissions?**

This error doesn't point to repository permissions. A `403` that names a GitHub Actions operation, like the `repository_dispatch` message you quoted, is a different error from a repository access failure, and it says nothing about repository access. It concerns what Claude can do with GitHub Actions.

The repository checks are meant for other cases: Claude replying "That environment or repo isn't configured for Claude Code", or reporting another 403 from GitHub. For those, you confirm that the organization shows **Connected**, that the repository reaches the channel, and, for a push, pull request, or comment, that it isn't marked **Read-only**.